**Q: Am I right that the initiating-coverage skill's projection assumptions deal only with revenue and leave costs and taxes out?**

No, they go beyond revenue. In Task 5 (Report Assembly) of the initiating-coverage skill, part of the equity-research plugin in Anthropic's anthropics/financial-services repository, Projection Assumptions ends with a 500-700 word part called "Other Key Assumptions". It covers five items:

- Gross margin evolution, with specific drivers and a bridge
- Operating expenses: R&D, S&M (sales and marketing) and G&A (general and administrative) as a percentage of revenue
- Working capital: DSO, DIO and DPO (days sales, inventory and payables outstanding) in specific days
- CapEx (capital expenditure) as a percentage of sales, with justification
- Tax rate assumptions